The prompt for a self-hosted Claude Managed Agents session should name the branch that the agent is to push to. The server has a list of allowed branches, set in `git.allowed_push_refs`, but it reveals them to the agent only after refusing a push. If `refs/heads/agent/` is allowed, for example, the prompt can tell the agent to push to `agent/fix-tests`.